**Q: How does the ap-processor skill in Anthropic's small-business plugin decide whether a vendor bill is okay?**

It uses a three-way match, comparing three documents that each answer a different question. The purchase order (PO) shows what was ordered and at what price. The receiving ticket or packing slip shows what actually arrived. The vendor bill shows what is being charged. When all three agree within tolerance, meaning any differences stay inside the allowed margins, the match is clean, and the skill says that bill "needs no attention beyond a glance." The skill is part of the small-business plugin in the GitHub repository anthropics/knowledge-work-plugins, and these rules are in its reference file `matching_and_exceptions.md`.